# Worked example: finding Code tab data on a Windows laptop

An administrator needs to locate what the Code tab of Claude Desktop, where Claude Code runs local sessions, has stored on a developer's Windows laptop. There are four stops.

**1. Transcripts.** Code tab transcripts sit next to terminal transcripts in `~/.claude/projects/`. On Windows, `~` stands for `%USERPROFILE%`.

**2. The Claude Desktop data folder.** On a Mac this would be one path, `~/Library/Application Support/Claude`. Windows has several candidates, and the administrator opens every one, because an older copy can stay behind when Claude Desktop moves its data to another folder:

```text
%APPDATA%\Claude
%LOCALAPPDATA%\Claude-Data   (including the folders inside it)

Installer downloaded from Anthropic:
%LOCALAPPDATA%\Packages\Claude_pzs8sxrjxfjjc\LocalCache\Roaming\Claude
%LOCALAPPDATA%\Packages\Claude_pzs8sxrjxfjjc\LocalCache\Local\Claude-Data

Microsoft Store:
%LOCALAPPDATA%\Packages\AnthropicPBC.Claude_fnn82j28hfe8t\LocalCache\Roaming\Claude
%LOCALAPPDATA%\Packages\AnthropicPBC.Claude_fnn82j28hfe8t\LocalCache\Local\Claude-Data
```

**3. Worktrees.** These are usually in `<project-root>/.claude/worktrees/` or in the folder given by the **Worktree location** setting. The administrator finds one that belongs to a session deleted earlier. Claude Desktop can leave a deleted session's worktree in place, for instance when it has uncommitted changes, is locked, or can't be removed.

**4. SSH session remains.** The developer's session list still shows several old SSH sessions. Claude Desktop's deletion of inactive local sessions leaves SSH sessions listed, along with their titles, folder paths, and branch names, until the developer deletes them. Deleting them may not finish the job, since unsent messages and copies of the conversations can stay on the laptop. The administrator looks for those in the Claude Desktop data folders from stop 2 and in the `~/.claude/projects/` folders whose names start with `ssh-`.